**How action buttons get under a chat message**

A chat message in the Claude Agent SDK email-agent demo gains a row of buttons only if its `actions` array is present and non-empty. Each entry, an action instance created by the agent, becomes an `ActionButton` placed after the content. The click handler calls `sendMessage({ type: "execute_action", instanceId, sessionId: message.sessionId })`, with `sendMessage` taken from `useWebSocket()`. The Actions Specification (v2) assigns this work to `MessageRenderer` in `client/components/MessageRenderer.tsx`.

```typescript
{message.actions && message.actions.length > 0 && (
  <div className="flex gap-2 mt-3 flex-wrap">
    {message.actions.map(action => (
      <ActionButton
        key={action.instanceId}
        action={action}
        onExecute={handleActionExecute}
      />
    ))}
  </div>
)}
```